Daniel, a cloud administrator at a publisher, has been waiting for colleagues to agree on how users will log in before touching the Google Cloud side of the company's Claude rollout. He can begin now, because the Google Cloud setup for Claude Desktop on 3P applies regardless of which authentication approach is chosen. It is done once per Google Cloud project.

He needs a project with Owner or Editor access. The first step is to open the Google Cloud console and enable the **Vertex AI API** for that project, at https://console.cloud.google.com/apis/library/aiplatform.googleapis.com. The API is listed under the Vertex AI name, the former name of Google Cloud's Agent Platform. After that come enabling the Claude models in Model Garden and granting access on the project's IAM page.